A site reliability lead named Tomasz keeps a text file of long prompts: one for incident write-ups, one for design documents, one for handing over the pager, one for reviewing spend. He pastes them in by hand and wishes something ready-made existed.

The Engineering plugin for Claude Cowork covers that ground, with skills for postmortems, design docs, on-call handoffs and cost reviews. Two of its skills, `/tech-debt` and `/standup`, come already structured to read a closed cycle and a channel window, meaning a stretch of time in a chat channel. They split the output into discussion themes versus operational watch-fors.

Tomasz adds the Engineering plugin and runs those two skills at the end of a sprint. If his admin manages plugins and this one isn't available yet, he can skip it, since a plain prompt for the retro and handoff works without it.